Better picture quality costs more CPU and bandwidth when capturing raw Zoom video on Windows, and the Zoom plugin's raw video capture guide offers five levels: 90P, 180P, 360P, 720P and 1080P. Its example picks 720P. Order matters, because the choice has to be made before the app subscribes to a user's video stream. The method that applies it on the renderer helper `videoHelper` is `setRawDataResolution`.

```cpp
videoHelper->setRawDataResolution(ZoomSDKResolution_720P);
err = videoHelper->subscribe(userId, RAW_DATA_TYPE_VIDEO);
```